**How to move from a target market to a reachable contact with the RocketReach connector for Claude**

These steps chain together several uses that RocketReach describes for its Claude marketplace connector.

1. **Try the service.** RocketReach's listing offers a free way to try it at rocketreach.co.

2. **Describe your ideal customer profile.** An ideal customer profile is a description of the kind of company you most want as a customer. Ask Claude to find matching companies through RocketReach. The connector can match on industry, headcount, revenue, funding, growth, location and tech stack.

3. **Look for signals.** A signal is an event or sign of interest that helps you choose whom to approach. RocketReach supports prospecting on companies hiring for specific roles, on company news such as funding, on people who recently changed jobs or were promoted, and on buyer intent. How deep the intent data goes depends on your plan.

4. **Find the person.** Once a company looks promising, ask for the right person there. The connector can identify that individual and return an email address and phone number.

5. **Check the address.** Before you write, have the connector confirm whether the email address is verified and can receive mail.

Each step works separately too. If you already know the company, skip to step 4, and if you already hold an address, step 5 alone tells you whether mail can reach it.